`-Dhttps.proxyHost` is one of the JVM's proxy settings, and the Anthropic Java SDK client follows such settings by default. A client built with no proxy configuration of its own, like the one below, uses whatever proxy settings the JVM has. Calling `proxy()` on the builder is the alternative for setting a proxy in code.

```java
import com.anthropic.client.AnthropicClient;
import com.anthropic.client.okhttp.AnthropicOkHttpClient;

AnthropicClient client = AnthropicOkHttpClient.builder()
    .fromEnv()
    .build();
```